**Printing a transcript: where are the speaker and the text?**

*New to this! I got a response object back from Claude using the OpenAI Python library, and I'd like to print it as "who: what". Where do those two pieces live?*

Both sit on the message inside the response's only choice. The Claude API's OpenAI SDK compatibility layer, which lets the OpenAI library talk to Claude, fully supports `choices[].message.role` for the author and `choices[].message.content` for the reply.

```python
import os
from openai import OpenAI

client = OpenAI(
    api_key=os.environ.get("ANTHROPIC_API_KEY"),
    base_url="https://api.anthropic.com/v1/",
)
response = client.chat.completions.create(
    model="claude-haiku-5-5",
    messages=[{"role": "user", "content": "Who are you?"}],
)
message = response.choices[0].message
print(message.role, message.content)
```